**Q: I'm budgeting for a security tool and assumed companies like Doppel just pick whichever model has the lowest token price. Isn't that how they compare costs?**

No. Doppel, the social engineering defense platform, weighs model cost by results: it looks at cost per task completed, not cost per token. Its reason comes from a test it ran from October 5 to 14, 2026, in which Claude Opus and Claude Sonnet investigated the same stream of alerts, following attacker clues to related domains. An Opus run cost about twice as much but found about three times as many distinct domains. In that test the more capable model, Opus, was the cheaper one per result, at about 30% less per domain found.